How does a Messages API request tell Claude which of your files to process with code? Upload the file through the Files API, keep the returned ID, and add the code execution tool to the request's `tools`. The user message then holds two blocks, the instruction and a pointer to the file. In the Anthropic Python SDK, with `client = anthropic.Anthropic()`:

```python
file_object = client.files.upload(file=Path("data.csv"))

content = [
    {"type": "text", "text": "Find the column averages"},
    {"type": "container_upload", "file_id": file_object.id},
]
tools = [{"type": "code_execution_20250825", "name": "code_execution"}]
```

The pointer block, which carries the `file_id`, has the type `container_upload`.